# Custom data retention period in Claude Enterprise

The custom data retention period can be shortened to clear stored Claude Enterprise data sooner, down to a minimum of 30 days. Anything outside the new period is scheduled for permanent deletion as soon as the change is saved, so exports have to be finished first. There are three limits. The period doesn't cover the memory of users who were already removed, chats in projects follow the project retention period instead, and artifacts published with a public link aren't deleted.